Priya maintains a data-cleaning skill for her analytics team. She edited the `name:` line in the skill's frontmatter, the block of fields at the top of the file, and pasted the new value from a chat message. Now the `/` menu in Claude Code doesn't show that value, and typing it does nothing.

Claude Code has refused the frontmatter `name`. In this case the skill itself still loads, and only the `name` field is ignored, unlike a refused directory name, which keeps the whole skill from loading. A name is refused if it holds hidden, direction-changing or blank-like characters, `<` or `>`, or is over 256 characters.

After starting with `claude --debug`, Priya searches the debug log for `[names]` and finds a line of this form:

```text
<name value> is not shown for <skill>
```

She retypes the `name:` line without the offending character and restarts.